A paralegal's extension in the Claude desktop app went dark after his firm restricted which ones staff may use. The firm's Owner has just approved it, and he is about to uninstall it and install it again.

He can skip that step if he got it from the in-app registry. His firm uses the desktop extension allowlist, which Owners and Primary Owners of Team and Enterprise plans manage. When an extension that the allowlist turned off gets added to the list, it turns back on the next time the Claude desktop app checks the allowlist, with no reinstall. Only extensions installed from the in-app registry come back this way. If he installed his from a file, it stays turned off, and he needs the allowlisted copy from the registry.